The registered CA, meaning the certificate authority you added to the tunnel in the Claude Console, is unaffected by server certificate renewal in the manual flow. This is the flow without programmatic access for Claude Platform MCP tunnels (research preview) on Docker Compose. The existing CA signs the new server certificate, and the result replaces `data/tls.crt` in the `mcp-tunnel/` deployment directory. The CA shown in the Console is the same before and after.